A museum audio-tour company generates narration scripts through one TypeScript function, and a dropdown picks the Claude model. The developer leaves the `thinking` field out everywhere and assumes every model will then behave alike. They do not, because in the Claude API the meaning of an omitted `thinking` field is set per model. Thinking here means the reasoning Claude does before it writes the answer.

Claude Opus 5.6, Claude Sonnet 5.6 and Claude Opus 5.5 think on every request, since thinking is always on for them. Claude Opus 5 and Claude Haiku 5.5 run adaptive thinking by default. Opus 4.8 and Opus 4.7 are the exception in the list: with no `thinking` field, they answered without thinking. To get reasoning from those two, the developer sends the field explicitly:

```typescript
thinking: { type: "adaptive" }
```